Get User, the Claude API endpoint `GET /v1/organizations/users/{user_id}`, can be called from a shell with curl to retrieve an organization member. The command below puts the user ID in the URL through `$USER_ID`, sends the optional `anthropic-version` header, and supplies the API key from `$ANTHROPIC_API_KEY` as a Bearer token in the `Authorization` header.

```bash
curl https://api.anthropic.com/v1/organizations/users/$USER_ID \
    -H 'anthropic-version: 2026-10-21' \
    -H "Authorization: Bearer $ANTHROPIC_API_KEY"
```